Kwame orders parts for a bicycle repair shop and codes on the side. In his copy of the Claude Agent SDK email agent demo, he wants a list of shipments with a button beside each one, and clicking it should tell the agent that the box arrived.

The demo's UI State and Components Specification, an undated proposal whose checklist is unchecked, describes what such a React component would receive. The TypeScript props have exactly two members:

```typescript
interface ComponentProps<T = unknown> {
  state: T;
  onAction: (actionId: string, params: Record<string, unknown>) => void;
}
```

`state` is the typed UI state, the persistent data that the component draws. For Kwame's list, `T` would be `PackageTrackerState`. `onAction` lets the component trigger an action: his button handler would pass the action's ID as a string and put details, such as which package was clicked, in `params`. The function returns `void`.